Building the cheapest working version from what is already at hand, and shipping it first to one real person nearby, are two of the steps described for a Claude marketplace skill named `what-if-the-lookout-built-this`. Both also appear among the items in the plain-verdict review that its listing promises. The skill belongs to the plugin What If the Lookout Built This, which is credited to Lex from SigmaStudioz.